To prepare a machine for Anthropic's containerized browser automation example, a developer needs an Anthropic API key and an installation of Docker with Docker Compose. The first step fetches the code:

```bash
git clone https://github.com/anthropics/claude-quickstarts.git
cd claude-quickstarts/browser-use-demo
```

The second step creates the environment file, which is then edited to hold `ANTHROPIC_API_KEY`:

```bash
cp .env.example .env
```

Those two steps make up the setup of the Browser Automation Demo with Claude, known by its directory name `browser-use-demo`.